Tired of interrupted runs, data engineer Victor decides Claude Code should wait forever. He sets the waiting time to zero, expects every deadline to disappear, and is surprised when a request still expires.

His setting was:

```bash
export API_TIMEOUT_MS=0
```

In Claude Code, a value of `0` turns off the request timeout, which defaults to 10 minutes. Other limits stay in place. The first-byte deadline, which bounds the wait for a streaming request's first response byte, doesn't turn off, and neither does the body idle timeout. A streaming request still runs under whichever of the two apply to Victor's connection. A non-streaming attempt keeps its 300-second limit in a local session and can still end with `Request timed out`. If every request fails that way with `0` set, versions before v2.1.305 need an update or a positive value.